Catching a change that breaks the made-up Tamberwick Home support desk takes tasks built for that job. One watches a handoff from `account` to `returns` (t13), one the rule against revealing a full address (t14), one a wrong pick (t15). Two test absent or nonexistent serial numbers (t16, t19), and two test two-turn threads (t17, t18). Any unrequested write fails them. Shortcuts are left to t01 to t03, and gaps remain: no unknown order number, just one loosely worded ask. In anthropics/single-agent-loop-kit these seven carry the tag `break-check`.